Sara plans the year's GKE upgrades for a media company and needs to know whether any cluster version is a hard deadline for the agent sandboxes her developers run.

One is. Self-hosted Claude Managed Agents sandboxes are managed by the Agent Sandbox controller, whose API version depends on the GKE version. GKE 1.35 serves `v1alpha1` alone. From 1.36.3-gke.1767000, GKE serves both `v1alpha1` and `v1beta1`. GKE 1.37.2-gke.1325000 removes `v1alpha1`. Every `cma-sandboxes` Helm release on the cluster must move to `v1beta1` before the cluster reaches 1.37.2-gke.1325000.

Sara sees what a cluster serves with:

```sh
kubectl api-versions | grep agents.x-k8s.io
```

She schedules the migration for as soon as both versions are listed, and includes a chart upgrade for releases still on 0.1.0, which uses `v1alpha1` alone. A cluster already on 1.37.2-gke.1325000 or later needs a recovery procedure in place of the normal steps.